Priya, a freelance developer, moves her desktop app from her personal Claude account to the one a client gave her. She expects the remote connection to her running coding session to carry over. It ends with this line:

```text
Remote Control stopped — the app running this session is now signed in to a different Claude account
```

Claude Code reports this when the program hosting the session, the Claude desktop app or an IDE, has switched accounts. That host supplies the session's login token, and when Claude Code asked it for a new one, it answered that a different account is signed in. Claude Code can't continue the ended Remote Control session under the new account. Priya needs to start a new Remote Control session under the client's account. Her local session keeps running without Remote Control until then.